For Claude Tag to use an MCP server in channels, an admin has to supply it, since cloning a granted repository leaves that repository's `.mcp.json` unloaded. One approach takes three steps in order. Move the `.mcp.json` into a plugin beside `.claude-plugin/plugin.json`, attach that plugin (to a bundle, or for all of Slack), and finish by adding whatever credential the server requires. The alternative skips plugins altogether and adds the MCP server as a connector.